The ap-processor skill in Anthropic's small-business plugin describes a single supply-house invoice covering several jobs as normal in the trades and as the most common source of bad margin data. Its coding rules give Claude two ways to divide one. When the lines carry job references, Claude splits by line; many suppliers print the job name or purchase order (PO) on each line. When the owner gives an allocation, Claude splits by that allocation and records it, so the same vendor gets the same treatment next time.